**Q: What's the first thing custom-connector checks?**

Whether the vendor has already shipped an MCP server for the system. The Claude for Manufacturing `custom-connector` skill says vendors have often done this quietly, without announcing it anywhere the customer would see. It calls this the most common good outcome and also the one most likely to be missed. By the skill's account, recognizing an existing vendor MCP and walking an admin through turning it on "is worth more than a week of wrapper code." In that case nothing needs building.